**Comment** is a control on live artifacts, the interactive pages that Claude saves on the device in Claude Desktop on third-party (3P). In version 20.3155.0 or later, a user can click it on a live artifact that is open beside its chat or task, and the comment goes into the message box for Claude. In version 20.10192.0 or later, commenting also works on the live artifact's own page. Claude Desktop then opens the chat or task that the comment goes to, and if that task is archived or deleted, the comment starts a new task.